**Getting a PNG of a PDF's first page**

A PNG file of page one of a PDF takes four steps in the pdf skill reference (`REFERENCE.md`) of the claude-agent-sdk-demos research agent from Anthropic: load the document, select the page, render it to a bitmap, and convert that bitmap to a PIL Image for saving. A larger scale value gives higher resolution, and the example uses 2.0 with the page left unrotated.

```python
import pypdfium2 as pdfium

pdf = pdfium.PdfDocument("document.pdf")
page = pdf[0]
bitmap = page.render(scale=2.0, rotation=0)
img = bitmap.to_pil()
img.save("page_1.png", "PNG")
```

The library doing the rendering is pypdfium2, through `page.render()` and `bitmap.to_pil()`.